Overflow on smaller screens was traced, in an example product dashboard, to fixed-width styles and similar layout patterns in the stylesheet `layout.css`. The scan reported 3 issues with line numbers and recommendations. The repair swapped the fixed widths for max-width, flex basis, and grid-template-columns with auto-fit, and introduced media queries for adjustments at particular breakpoints, the viewport widths where styles change. Both the scan and the repair were carried out by Claude Code, as the first two steps of the refactor in Anthropic's October 10, 2025 article "Build responsive web layouts".